Reviewing a cell map that Claude Science produced from his kidney samples, a nephrology researcher named Haruto had two questions. How big is the cluster labeled with one cell type, and what defines it? And where does his favorite transporter gene show up?

Both answers are inside the single-cell viewer in Claude Science, opened on a computer. Selecting the name of a cell type reveals its cell count and the genes that mark it. For the second question, Haruto selects **Gene** and types the transporter's name into the search, and the map shows where that gene is active. His search might come up empty because the gene isn't part of the map yet. In that case he asks Claude in the chat to add the gene.